`states.has(event.tool_use_id)` is the guard that lets the first processed `user.tool_confirmation` decide a tool call in the Claude Managed Agents (beta) TypeScript reference loop. The sender is not checked, so another client or an earlier run of the process can approve, and an allow ends a prompt still open. A script holding an API key, a Claude API access token or a self-hosted worker's cloud credentials could approve its own call. Keep those away from it, or record the user's answer before sending and run an `ask` call only if that record allows it.

```typescript
if (!states.has(event.tool_use_id)) states.set(event.tool_use_id, event.result);
```